**The memory tool and memory tool helpers**

The memory tool is a Claude Messages API feature that lets Claude store and read information across conversations. The information is kept in a directory of memory files. Memory tool helpers are SDK helpers that handle the memory tool's interface and its tool-use loop. With the helpers in place, the developer's code supplies only the storage.